Returning to a beekeeping advice app after a long break, its maintainer finds Claude Sonnet 4.5 named in the configuration and asks whether that choice still stands.

The answer turns on who operates the platform the app calls. On Anthropic-operated platforms, Claude Sonnet 4.5 is retired, and Anthropic's model deprecations listing gives its retirement date and recommended replacement. Partner-operated platforms set their own retirement schedules, so an app that reaches Claude through a partner has to check that partner's timeline.

One capability matters when choosing a successor. Context awareness, meaning the model tracks its remaining context window during a conversation and plans tasks around it, exists only in Claude Sonnet 4.5 and Claude Haiku 4.5. If the hive-advice features depend on it, Claude Haiku 4.5 is the only other model that has it.